**The Trusted Devices enrollment email**

Trusted Devices, the device verification setting for Claude Code Remote Control, notifies a member by email when a device enrolls. The subject line is `Security alert: new trusted device added to your Claude account`. If the sign-in wasn't theirs, the member should revoke the device. Some browsers with a device-bound sign-in, where the browser ties the sign-in to a key stored on the computer, don't trigger the email.